**`CLAUDE_CODE_WEBFETCH_CACHE_TTL_MS`**

The Claude Code environment variable `CLAUDE_CODE_WEBFETCH_CACHE_TTL_MS` controls how long WebFetch, the tool that fetches web pages, keeps each fetched page in its cache. The unit is milliseconds, and the default is `900000`, or 15 minutes. Only plain digits are accepted: `0`, a decimal, or any other spelling leaves the default in place.

```json
{
  "env": {
    "CLAUDE_CODE_WEBFETCH_CACHE_TTL_MS": "60000"
  }
}
```

This settings `env` block shortens the cache time to one minute. Claude Code reads the value once per launch, so the edit applies the next time you launch `claude`.